The integrator prompt of the Clinical Trial Forecast skill, in Anthropic's anthropics/life-sciences repository, directs its agent to read three inputs before rewriting the synthesis for a report section. The first is the current synthesis at `knowledge/{{section}}.md`, a file that may not exist. The second is the extracted evidence at `topics/{{section}}/SECTION.md`. The third is the set of new research answers, which are files under `research/{{iteration}}/`. The names in double braces are template placeholders.